**Choosing a tool in Cucumber Studio MCP**

Cucumber Studio MCP, listed in the Claude plugin marketplace, is a Model Context Protocol (MCP) server that connects LLMs to Cucumber Studio's testing platform by way of the Cucumber Studio API. Its listing names fourteen tools. This guide sorts them by the kind of data in question, going by the tool names.

**When the question is about projects,** there are two options: `cucumberstudio_list_projects` and `cucumberstudio_get_project`.

**For scenarios,** the choice is among three tools. `cucumberstudio_list_scenarios` is the list tool, `cucumberstudio_get_scenario` is the get tool, and `cucumberstudio_find_scenarios_by_tags` is the one named for tag lookup.

**Action words** have a matching set of three: `cucumberstudio_list_action_words`, `cucumberstudio_get_action_word` and `cucumberstudio_find_action_words_by_tags`. Scenarios and action words are the only two kinds of data with a find-by-tags tool.

**Test execution data** is the largest group, with six tools:

| Data | List tool | Get tool |
|---|---|---|
| Test runs | `cucumberstudio_list_test_runs` | `cucumberstudio_get_test_run` |
| Test executions | none listed | `cucumberstudio_get_test_executions` |
| Builds | `cucumberstudio_list_builds` | `cucumberstudio_get_build` |
| Execution environments | `cucumberstudio_list_execution_environments` | none listed |

Two gaps in that table matter when picking a tool. Test executions appear only under a get name, in the plural, and execution environments appear only under a list name. Test runs and builds follow the same list-and-get pairing as projects.

Across all fourteen names the verb is always list, get or find, and every name begins with `cucumberstudio_`. The groups add up as two project tools, three scenario tools, three action word tools and six test execution tools.